Splitting a long configuration into folders seemed like a tidy afternoon job for the developer of a comic-book cataloging app. After he moved a data lookup into a child module, `terraform init` failed while searching for a provider under HashiCorp's namespace.

The Anthropic Terraform provider's source address is `anthropics/anthropic`. Each module that uses the provider's resources or data sources has to state that address in its own `required_providers` block:

```hcl
source = "anthropics/anthropic"
```

His new module lacked the declaration, so Terraform looked for `hashicorp/anthropic` instead. Having the line in the root configuration doesn't cover the child module. The requirement applies even to a module like his that only reads data sources, and he should repeat the line in every further module he extracts that uses the provider.